**Q: We've set up several connectors for our teams, and I'd like to know who is using which, and in what product. Can the Claude platform's organization Analytics API slice it that way?**

It can. The `AnalyticsConnectorActivity` object holds per-connector activity data for a given day. To divide that activity further, choose a dimension from `AnalyticsConnectorGroupBy`, which has three values:

```
AnalyticsConnectorGroupBy = "product" or "rbac_group_id" or "user_id"
```

Grouping by `"user_id"` addresses who is using a connector, `"product"` addresses where it is being used, and `"rbac_group_id"` gives a view by group. These are the same three dimensions that `AnalyticsArtifactGroupBy` offers for artifact activity.